The `tool_result`-only rule for files in a Claude conversation is narrow. It covers text that other people can edit and that the user would not expect Claude to trust. Outside that category, ordinary placements remain available: a file the user expects Claude to follow can go in a user message, and an instruction file that only the developer controls can go in a system message, which Claude follows as the developer's instruction.